After the business profile is saved, onboarding to Anthropic's Small Business plugin is meant to lead into another skill the owner can try. In an example first session with a fictional hardware store owner, Claude suggests the invoice reminder skill, which starts with the words "invoice chase." Making such an offer in a natural way at the close is required by the pass criteria for smb-onboard, the plugin's setup skill.